Watching her terminal during a first run, a site reliability engineer sees a warning about a dropped connection and reaches for the restart key. In the OpenShell demo for Claude Managed Agents (`anthropics/claude-quickstarts`), that line is expected once, about ten seconds after a sandbox starts:

```
level=WARN msg="stream disconnected; reconnecting"
```

NVIDIA OpenShell, the runtime that confines the sandbox, reloads its settings once at that point and closes the sandbox's open connections. The worker, `ant beta:worker run`, reconnects without losing a tool call, so she has nothing to fix. A second message marks the normal end. About a minute after the agent finishes, the worker prints `session idle after end_turn; stopping` and exits, and the `start.sh` log then shows `[on-work] ... worker exited rc=0, stopping shs-...`.